Consider a session that has sat unused for 10 days, all of them during a rollback period in which self-hosted Claude Managed Agents deleted nothing. Reapply a 7-day limit and that session's `/workspace` files can be gone in minutes, along with those of any other session past the limit. The cause is that idle cleanup treats the days when it was disabled as idle time. The safe order is to copy wanted files out before the limit returns.